**Sequence of a combined request in tax-season-organizer**

The stages below follow one request through tax-season-organizer, a skill in Anthropic's Small Business plugin that prepares US federal tax material for an owner's accountant. The owner runs a US business, has said that the books are closed, and asks for a "year-end summary."

**Stage 1: Reading the request.** The skill sorts requests by keyword. Terms such as contractors, W-9, year-end, 1099 and 1099-NEC signal 1099 prep, while estimated payment, quarterly taxes, safe harbor, how much to set aside and Q1–Q4 signal the quarterly estimate. An ambiguous message calls for asking whether the owner wants the estimate, the 1099s or both. This owner needs both.

**Stage 2: 1099 prep.** In a combined run the skill puts this mode ahead of the estimate, on the grounds that it drives the most action items.

**Stage 3: Pulling the financials.** The quarterly estimate runs last. It begins with a Profit & Loss report from whichever ledger is connected, whether QuickBooks, Xero, Zoho Books, NetSuite or MYOB. The report spans January 1 to the final day of the latest completed quarter and supplies gross revenue, total expenses and net ordinary income. With no ledger connected, the owner is asked for a CSV upload or pasted numbers.

**Stage 4: Self-employment (SE) tax.** Annualized net profit, meaning the projected full-year figure, is multiplied by 0.9235 and by 0.153. Half of that SE tax is deductible and offsets income, so it is subtracted from annualized net profit to give adjusted net.

**Stage 5: Timing.** Any due date that passed unpaid is named, with its catch-up amount listed separately from the next payment. Claude is to flag that penalty and interest apply and to leave them, unestimated, to the accountant. Once no quarters remain, the amount is due with the return.